Two cofounders of a wedding-planning app disagree about their Claude features. One says a seating-chart button and a blank "ask me anything" panel are the same thing underneath, since both call the same model. The other feels they differ but can't say how.

Claude Platform draws the line at who decides what Claude is used for. In a promptable offering, end customers (your own customers) have something close to general API access to Claude, so they decide. In a non-promptable offering, your product decides, by reliably limiting the instructions, the output, or both. The blank panel leaves the purpose to couples, while an enforced seating-chart button fixes it in the product. The difference takes effect when the cofounders offer end customers Enterprise Frontier Safeguards (EFS) or, on certain models, zero data retention (ZDR).